**Do I have to tell Claude which repo to work in every time I send it a coding task from Slack?**

No, Claude picks the repository automatically. In the Claude Code and Slack integration, which Anthropic introduced on December 8, 2025, Claude gathers context from recent channel and thread messages in Slack and feeds it into the Claude Code session. It uses that same context to choose which repository to run the task on. The choice is made from among the repositories you have authenticated to Claude Code on the web, so the set you've authenticated there defines what Claude selects from.